# Questions and answers: polling, canceling and retrying in the Claude API

**How does a program learn that a Message Batch has finished?** It polls `GET /v1/messages/batches/{message_batch_id}`, which retrieves the batch and is idempotent. A Message Batch is a set of Message creation requests submitted through `POST /v1/messages/batches`.

**Where are the results, and in what format?** The retrieve response contains `results_url`, and the program makes a request to that address. `GET /v1/messages/batches/{message_batch_id}/results` streams a batch's results as a `.jsonl` file.

**Does canceling stop a batch at once?** Not necessarily. After `POST /v1/messages/batches/{message_batch_id}/cancel`, the batch moves to a `canceling` state, and in-progress requests that are non-interruptible may be completed before the cancellation is final. Canceling is allowed any time before processing ends.

**Is canceling the same call as deleting?** No. Deletion uses its own method and path, `DELETE /v1/messages/batches/{message_batch_id}`.

**How can a recent batch be found?** `GET /v1/messages/batches` returns every Message Batch in a Workspace, newest first by creation.

**In the beta Messages API, which resumption error calls for repeating a request unchanged?** That error is `resumption_token_check_unavailable`, returned with HTTP 529. It arises when the server is temporarily unable to check `resumption.token`, the token from a paused response. The token stays usable, so the caller sends the same request again. The other four resumption errors return HTTP 400.